**Giving Claude AWS access without storing access keys**

To let Claude call AWS without keeping an access key in Claude, have it sign in with a short-lived identity token instead. The token identifies two things: your organization and the requesting agent, meaning Claude's identity in a single Slack channel. An IAM role in your account decides through its trust policy whether a token is acceptable, and Claude then acts with whatever permissions the role has. Claude Tag calls this setup an AWS role connection.